**Older Docker Engine releases and local-network exposure of Claude Managed Agents**

Publishing a port on loopback does not keep neighbors out on every Docker Engine version. Some releases earlier than 28.3.3 let other machines on the host's local network connect to the self-hosted Claude Managed Agents server run with Docker Compose, even though the default publishes it only on the host's `127.0.0.1`. Whoever connects talks plain HTTP, because that is what this development stack serves. The port in question is 8400, and the setup asks for the latest version of Docker Engine.